**Cowork refused to read a file for my artifact because it's outside the connected folders. Can I just symlink it in?**

A symlink won't solve it, because a path that passes through a symbolic link is itself one of the reasons Claude Code can't confirm a file. In a Cowork session running locally in the Claude Desktop app that can't show an approval card, such a file is refused.

To get that exact file into the artifact, copy it into one of the session's connected folders as a regular file and ask Claude again. If the exact file doesn't matter, there is usually nothing to do: the refusal message tells Claude to use a plain file inside the connected folders instead.